**A colleague moved departments and I took her out of our group, but she can still open a deck in Claude that was shared with that group. What's going on?**

Two explanations are possible. When a Claude artifact is shared with a group, access follows current group membership, and someone removed from the group loses access through it shortly after the change syncs. That applies to removals made through your identity provider too, so a very recent change may not have taken effect yet. The other possibility is that the deck reaches her another way. She keeps access if the artifact was shared with her directly or through another group she still belongs to.